**Pairing Claude's output with its input and score**

One step of a Claude prompt evaluation produces a single record per test case: Claude's response, the test case that prompted it, and a score, bundled into a Python dictionary. The response comes from `run_prompt`, which fills the prompt template with the test case and calls Claude. The score is fixed at 10 until a grader is written, so it says nothing yet about quality. In Claude Academy's course "Building with the Claude API", the function that builds this record is `run_test_case`.

```python
def run_test_case(test_case):
    output = run_prompt(test_case)

    # TODO - Grading
    score = 10

    return {
        "output": output,
        "test_case": test_case,
        "score": score
    }
```